**Token from one parent organization rejected in another**

*We run the same collector against two separate parent organizations, and a config mix-up crossed their saved tokens. What would the Claude Compliance API say, and what else produces that error?*

Both paginated endpoints for local sessions (sessions that run on users' machines), the list and the messages endpoint, return a 400 `invalid_request_error` for any `page` value they cannot decode:

```text
The page parameter is not a valid cursor for this request.
```

A token issued under a different parent organization is one trigger. You also see it when a token was truncated or altered after you stored it, or when a different endpoint issued it. The messages endpoint adds two more cases: a cursor issued for another session, and one issued for another sort `order`.